Sector, revenue, headcount by function, the tech stack mentioned and any AI or automation initiatives already in flight form the per-company profile for a portfolio AI scan, drawn from quarterly updates, board decks and financials. A user who supplies a single company still gets the scan, though without the ranking across the portfolio. These extraction rules belong to `ai-readiness`, the private-equity skill in Anthropic's GitHub repository anthropics/financial-services.